**External sharing**, the claude.ai setting that allows public links to Claude Code artifacts on Team and Enterprise plans, can be reversed. Turning it back off under **Organization settings > Artifacts** blocks access through public links that already exist, but it leaves each artifact's audience unchanged. If an Owner re-enables the setting, those links grant access again. Artifacts are the interactive web pages that Claude Code publishes from a session.